**Q: My computer use agent has run fine on Claude Haiku 4.5 with `computer_20250124`. After moving to Haiku 5.5, the request is rejected. Which version should I be sending?**

Claude Haiku 5.5 (`claude-haiku-5-5`) answers `computer_20250124` with a 400 error, so that tool version has to go. Its replacement depends on where you call the model:

| Platform | Use with Claude Haiku 5.5 |
|---|---|
| Claude API | `computer_toolset_20260801` toolset |
| Google Cloud | `computer_toolset_20260801` toolset |
| Amazon Bedrock | `computer_20251124` |

Because Amazon Bedrock takes a different identifier from the other two, a codebase that targets both Bedrock and the Claude API should select the computer use version per platform instead of sharing one constant.